To have an agent in Claude Managed Agents answer messages while a slow tool call is still running, you opt in one session at a time, at the moment the session is created. The request that creates the session carries the value `{"type": "enabled"}` in a field named `async_tools`. That field switches on the async tools beta for the new session:

```json
"async_tools": {"type": "enabled"}
```